**When resolution changes alone have not tuned the agent**

A team has compared 720p, 1366×768 and 1080p images for its computer use agent on Claude Sonnet 5 and wants another way to adjust the agent's behavior. Such an adjustment exists in the setting that balances the model's intelligence against the tokens it spends, called effort. Trying different effort levels can help shape computer use behavior. To learn which combination of resolution and effort is ideal for its workload, the team should conduct its own testing.